**Which headers a chat file download takes**

Downloading a file referenced in chat messages through the Claude Compliance API involves a short header list with one optional entry. The optional one is `x-api-key`, a string. The other, not marked optional, is the string header `anthropic-version`, which can be sent as `anthropic-version: 2026-10-21`. These two are the headers defined for `GET /v1/compliance/apps/chats/files/{claude_file_id}/content`, the endpoint named "Download file content", which returns the file's binary content.